`from=1180` in the command below asks the Compliance API for a consistency proof starting at a held checkpoint of tree size 1180 in the Access Transparency transparency log (beta).

```bash
curl --fail-with-body -sS -G \
  "https://api.anthropic.com/v1/compliance/transparency_log/consistency" \
  --data-urlencode "from=1180" \
  -H "x-api-key: $ANTHROPIC_COMPLIANCE_ACCESS_KEY" \
  -H "anthropic-version: 2026-10-21"
```

The JSON reply has three fields. `type` equals `transparency_log_consistency_proof`, `hashes` lists the base64 proof hashes in RFC 9162 order, and `checkpoint` is the latest signed checkpoint, which carries the tree size.